A junior developer at a concert ticketing company learns best from working code. She has to build a custom on-screen component for her company's commerce agent and would like to read a few finished ones first.

The anthropics/commerce-agents repo contains seven. Each is a presentation extension, a UI component that belongs to one vertical, and they are spread over three example industries:

- Travel, in `examples/travel/api/`: `itinerary.py` and `occupancy.py`.
- Telecom, in `examples/telecom/api/`: `plan_matrix.py` and `plan_mix.py`.
- Entertainment, in `examples/entertainment/api/`: `venue_map.py`, `hold_view.py` and `event_pacing.py`.

Entertainment, with three files, is the industry nearest to her own work. To see how an extension is handed to an agent, she can open `examples/travel/api/main.py`, where it is passed as `extra_presentation_tools`.